**A handover conversation about replacing the original tunnel host**

Two administrators discuss a Claude Enterprise MCP tunnel that runs on two Docker Compose hosts.

**Priya:** The machine we set up first has to be returned. Do we lose the connectors?

**Tomas:** No. Removing one install keeps the tunnel and its connectors. Only for the last install would we remove the tunnel instead.

**Priya:** The second host borrows the first one's certificate, though.

**Tomas:** That is the single situation where the certificate authority, the CA, has to move: a first host leaves and an added host that uses its certificate stays. We make the added host the first host. Everything in `data/` gets copied over with the same owner and mode, apart from `connect-token`. The transfer copy gets deleted, and our backup of `data/` stays. Next the daily renewal moves to that host, and last we create both containers again there.

**Priya:** And shutting down the old machine?

**Tomas:** After a test call succeeds on the remaining host, we run this in the old deployment directory:

```bash
docker compose stop tunnel-client && docker compose down
```

Any daily renewal of that install comes out of the host's schedule. If `docker compose ls -a` lists more projects from the directory, each gets the same command with `-p <name>` following `docker compose` both times.

**Priya:** Can the files stay on disk?

**Tomas:** They go in the final step, after the revocation steps, so that a new install doesn't use the CA again. We confirm first that the CA is on the new first host, and we touch only the departing install:

```bash
sudo rm -r /path/to/mcp-tunnel/data
```

The full path protects other directories called `data`.

**Priya:** Does the backup go as well?

**Tomas:** Not yet. It is deleted when no install uses that CA.